`!help`, `!mute`, `!unmute`, `!restart` and `!fast` are the Claude Tag commands that your organization's members can use in a Slack Connect channel, a channel your Slack workspace shares with another company. Each is sent after the mention:

```
@Claude !mute
```

People from the other company can use only `!help`. Other Claude Tag commands do nothing in a Slack Connect channel.